Writing the setup notes for an open-source meeting-minutes tool, a maintainer wants one complete list of the optional add-ons that users of the `anthropic` Python package might need. So far he has collected install lines from scattered bug reports.

The Anthropic Python SDK offers five pip extras, which are optional installs named in square brackets. Four add a platform integration and one improves async performance:

```bash
pip install "anthropic[bedrock]"       # Amazon Bedrock
pip install "anthropic[aws]"           # Claude Platform on AWS
pip install "anthropic[vertex]"        # Claude Models on Google Cloud (Google managed)
pip install "anthropic[google_cloud]"  # Claude Models on Google Cloud (Anthropic managed)
pip install "anthropic[aiohttp]"       # improved async performance
```

His notes can tell each user to choose the line that matches where their Claude access lives. Microsoft Foundry has no entry in the list because the base package, installed with `pip install anthropic`, already supports it.